**Why a late instruction leaves the prefix hash alone**

A prompt cache hit on the Claude API depends on the prefix hash staying the same, and content that comes after the cached prefix does not affect it. This gives a two-step recipe. First, put `cache_control` on the final block that never changes between requests: the close of the tool definitions, the close of the top-level `system` field, or a settled point in the history. Second, add the new instruction after that block as a `role: "system"` entry in `messages`. That entry is a mid-conversation system message, and positioned there it keeps the cache hitting.